Charm Industrial removes carbon from the atmosphere by converting agricultural and forestry residues, which hold carbon that plants captured from the air. Corn stover and wildfire mitigation thinnings are two examples of these residues. The company runs this biomass through specialized fast pyrolysis machines, which transform it into a stable, carbon-rich bio-oil. That bio-oil is then permanently stored in underground wells overseen by the Environmental Protection Agency.